The first message that Tomás sends to his lab's Linux analysis server fails with a connection problem, yet the second one goes through. He uses an SSH remote session in Claude Desktop on third-party (3P), so Claude Code runs on that server, which reaches the inference endpoint only through a proxy exported in `/etc/profile.d`.

This is how login shell variables work. In Claude Desktop 20.3155.0 or later, the app uses the proxy and certificate variables of the SSH user's login shell, but only after a first failure. A message fails because Claude Code on the host can't connect, the user sends another, and Claude Code then starts with those variables. They are not used at all if Claude Code managed settings, on the device or the host, set a proxy or certificate variable.

To avoid the failed message, Tomás sets `HTTPS_PROXY` under `env` in `~/.claude/settings.json` on the server.